**Q: How does tax-season-organizer figure out whether I want a quarterly estimate or 1099s? I don't always use the right jargon.**

Claude reads your message and its context for keywords. In this skill from Anthropic's Small Business plugin, phrases like estimated payment, quarterly taxes, how much to set aside, safe harbor, or Q1/Q2/Q3/Q4 lead to the quarterly estimate. Words like 1099, 1099-NEC, year-end, contractors, W-9, send 1099s or file 1099s lead to year-end 1099 prep. When your intent is unclear, Claude is told to ask: "Are you looking at your estimated tax payment for this quarter, or are you preparing 1099s for your contractors — or both?"